**You synced recently**

**You synced recently** is a message that claude.ai organization settings can show when an Owner on a Team or Enterprise plan re-syncs a plugin marketplace, the Git repository that lists the organization's plugins. The message gives a number of seconds. Wait that long, then open the menu in the marketplace's row and select **Re-sync** again, or **Check for updates** if that is the label the menu shows.